**Q: My tech lead wants a status check before we ship. We dial Claude's effort down for easy follow-ups inside one conversation. Is that generally available on any platform?**

Not on any platform that lists it. The feature is per-message effort, a Messages API capability in which a `role: "system"` message with empty `content` carries a new level in `output_config.effort`. Its status is beta on the Claude API, both Google Cloud offerings, Microsoft Foundry, both Amazon Bedrock offerings and Claude Platform on AWS.

Requests opt in with the beta value `mid-conversation-output-config-2026-07-01`. Leaving the header out produces a 400 error, `messages.N.output_config: Extra inputs are not permitted`, where `N` is the index of the system message.

Tell your lead that model coverage is limited too. Only select models work, the list differs by platform, and Claude Fable 5 is an example of an unsupported model.